**Essay: why an agent's first plan is rarely its best one**

A plan made before any data arrives rests on guesses. An agent that reasons only at the opening of its turn commits to those guesses and carries them through every tool call that follows, whatever the tools report. Claude Platform addresses this with interleaved thinking: on supported models such as Claude Opus 5.6, once a tool has returned, Claude can reason about the result before it calls another tool or answers. Lacking the feature, Claude thinks exactly once, as the turn begins.

An invented inventory question shows the gap. A user asks whether product MUG-7 will sell out before a reorder lands. Claude thinks and calls a lookup tool named `get_record`, which reports 140 units in stock and weekly sales of 20, 35 and 61. The agent that thinks once moves directly to supplier SUP-2, learns that the lead time is 2 weeks, and replies that stock should last. The interleaving agent pauses over the sales figures, sees that they are climbing, and concludes that an average would come out too low. It then requests the identical supplier record, reasons that 2 weeks of such growth call for more than 140 units, and replies that a sell-out in the second week is likely.

Both agents chained two calls, because chaining works with or without interleaved thinking. What moved was the position of the thinking within the turn. The pause is also not guaranteed after every result. Interleaved thinking belongs to adaptive thinking, the mode in which Claude determines when more thought is needed, so Claude Opus 5.6 picks which results deserve reflection. The benefit is greatest for agents whose next step hinges on what a tool has just returned.